After tightening outbound network rules, a release engineer named Felix finds that Claude's finished work no longer arrives on the team's git server. His setup had the host machine push results when a job ended.

The cause is the route that the push takes. On a self-hosted Claude Code runner, a push to your git host from the `--push-outcome-on-release` flag or from a lifecycle hook skips the self-hosted Agent Proxy (public beta). The runner egress rule, which blocks traffic that goes around the proxy, stops it.

Opening the git host in the egress rule has a cost: such pushes run as the runner's user, so a host opened for them is open to sessions too. The fix is to have the session push its own work instead of leaving the push to the runner or a hook.